Attach and detach requests in the Claude Tag API (beta, Claude Enterprise organizations only) respond differently when repeated. A Bundle is attached to a Slack channel or workspace at most once, so a second attach returns `200` with the existing Bundle target, the record of that attachment. A second detach of the same Bundle from the same channel or workspace returns `404`.